Viktor manages devices at a civil engineering company where Claude Desktop on 3P was configured through Setup. He wants to push just the company logo by MDM and fears that a new profile will wipe out the existing settings.

It will not. When `deploymentLogo` (since version 5.11492.0) is alone in an MDM profile, or accompanied only by app-behavior keys, settings from other sources stay in force. Such a profile does carry the same costs as one holding `organizationAnnouncement`, and Viktor should weigh them before deploying. All devices should be updated first. A first profile blocks WSL (see `disableWslSessions`). Over a Setup configuration, the profile also takes Code's shell offline on macOS and Linux until Setup sets `allowedEgressHosts`.